A handler that only switches on HTTP status misses a whole group of failures in Go programs that call the Claude API. Network trouble also makes `client.Messages.New` return a non-nil `err`, yet there is no `*anthropic.Error` inside it to unwrap. The sign is a false result from `errors.As(err, &apierr)`. These are transport-level errors, for instance a `*url.Error` around a `*net.OpError`, and the Go SDK pattern gives them the `else` branch.

```go
_, err := client.Messages.New(ctx, params)
if err != nil {
    var apierr *anthropic.Error
    if errors.As(err, &apierr) {
        log.Println("API error", apierr.StatusCode)
    } else {
        log.Println("transport error", err)
    }
}
```